Marta maintains a set of build scripts on a Linux workstation. She asks Claude Code for a deep review of the copy of the repository on her disk, and the upload is refused with a message about her current branch.

Claude Code 2.1.285 changed how the `/ultrareview` command on macOS and Linux handles symbolic refs, which are git references that point to another reference rather than directly to a commit. When the command uploads a local checkout, it now leaves symbolic refs out. If the checkout's current branch is itself a symbolic ref, the checkout is refused, and Claude Code explains the refusal.

Marta's current branch is a symbolic ref, so her checkout falls under the refusal. Symbolic refs elsewhere in her repository would only have been left out of the upload.